**Is a `wrong curve` handshake failure Anthropic's problem or mine?**

*Our Claude API client dies during the TLS handshake on a P-384 host. Do I wait for a server-side fix?*

Waiting won't help, because the change belongs in your client. The certificates for `api.anthropic.com`, `platform.claude.com`, and `claude.ai` are moving to P-384 keys, and an error such as `wrong curve` has two remedies. The recommended one is to enable TLS 1.3, which the Claude API will require in the future anyway. The other is to enable the P-384 curve, named `secp384r1`.

Treat either one as an addition. Leave the TLS versions and curves you already have switched on, since disabling them can break connections.